**Uploading rubrics and inputs for Claude Managed Agents**

To supply a rubric file or an input file to Claude Managed Agents, a developer uploads it first, and the upload no longer depends on a files beta header. An older integration that keeps sending `files-api-2025-04-14` will go on working and will get responses in the older shapes, while a new one can leave the header off. The endpoint belongs to the Files API, now out of beta:

```
POST /v1/files
```